**Question (from an engineer auditing message history):** Our logs show `user` messages that no human typed. They contain only tool results. Is that legitimate, and does it matter for our "user confirmed" flag?

**Answer:** It's legitimate with async tools on the Claude Messages API, where your application answers a slow call with a `tool_result` block whose `status` is `"running"` and sends the outcome later. If Claude has already ended its turn when the work finishes, you can deliver those late results in a `user` message that holds nothing else.

It does matter for your flag. Your application composed that message, and the user never wrote it. If Claude's next response calls something risky, such as a payment or a deploy, don't count the results-only message as the user's approval of that call.